A marketing assistant at a coffee roastery has written an unpaid announcement about a new blend. The company's account lives on a community-run Mastodon server, and he does not know whether a business post like this would be welcome there.

He can check the draft with `mastodon-instance-norms-review`, a skill in the Mastodon Posts Skills - Automations.app plugin, which Automations.app offers in the Claude marketplace. An instance is a single Mastodon server. Per the listing, the skill reviews whether an organic brand post fits the selected server's local rules, culture and moderation expectations, so the judgment is tied to the particular server chosen and not to Mastodon in general. Timing is part of the description as well: the review takes place before any human publication. For the assistant, that means running the review on his announcement first, ahead of a person publishing it.